**Availability of Claude Enterprise project tags**

Project tags, which group Claude Enterprise project spend by codes such as a charge code, were in beta and already on for eligible organizations as of Anthropic's November 6, 2026 announcement. Some organizations were left out at that time, including those with a HIPAA configuration, customer-managed keys, zero or minimal data retention, or data stored outside the US.